A developer at a retail chain needs the same two lookups, sales and stock, for each of its stores, followed by a simple comparison. His prototype has Claude request them store by store and read every raw response.

Two signs point to Programmatic Tool Calling (PTC), the Claude API feature in which Claude writes code that calls tools from the code execution environment. The first is that multiple tool calls are needed in sequence or in loops across similar entities, much like checking expenses and budgets for each member of a team. The second is that computational logic can reduce what has to flow through the model's context. With PTC, Claude's code can loop over the stores and do the comparison itself, keeping raw responses out of the context. The lookups must be safe to repeat without human oversight.